Priority Tier is visible in one of the two endpoints of the legacy Usage and Cost API for Claude Console organizations. The usage endpoint, `/v1/organizations/usage_report/messages`, reports it as the value `priority` of the `service_tier` dimension, on which results can be grouped or filtered. The cost endpoint, `/v1/organizations/cost_report`, does not provide Priority Tier costs.

```bash
curl "https://api.anthropic.com/v1/organizations/usage_report/messages?\
starting_at=2025-01-01T00:00:00Z&\
ending_at=2025-01-08T00:00:00Z&\
group_by[]=service_tier&\
bucket_width=1d" \
  -H "anthropic-version: 2026-10-21" \
  -H "x-api-key: $ANTHROPIC_ADMIN_KEY"
```